**My timestamp check rejects a plugin by two seconds**

*After a resent Create a plugin request hit `409 plugin_name_taken`, I fetched the plugin. My key made it, but `created_at` is two seconds before the time my build machine logged for the first attempt. So it's an older plugin?*

Not necessarily. You are comparing a time from your machine with a time from the Claude Platform Plugins API server, and the two clocks can differ. The rule is that `created_at` must not be earlier than your first attempt, but you should allow for that clock difference when applying it, so an exact comparison is too strict. Build a tolerance into the check. The ownership condition still applies separately, and a plugin created before your first attempt even after the allowance is not one to continue with.